A single sentence from a user can set off a whole chain of tool calls without the user spelling out the steps. The Claude Academy course "Claude with Amazon Bedrock" shows this with "Set a reminder to go to the doctor. The appointment is in 100 days". In that Python example, the planning comes from Claude, which divides the request into logical steps automatically and describes its plan ahead of each call to `get_current_datetime`, `add_duration_to_datetime` and `set_reminder`.